An IT lead at a regional credit union is writing a short guide for his team on asking Claude about their Zoom support bot. He wants to know which wordings are tied to the plugin's material on that product, since his engineers usually abbreviate the product's name.

In the partner-built Zoom plugin, found in Anthropic's `anthropics/knowledge-work-plugins` repository, the reference skill for Zoom Virtual Agent is `build-zoom-virtual-agent`. Its front matter, the settings block at the top of its `SKILL.md` file, lists four trigger phrases:

```yaml
triggers:
  - "virtual agent"
  - "zva"
  - "virtual assistant sdk"
  - "knowledge base sync"
```

The short form "zva" is on the list, so the team's abbreviation is covered. The other three phrases are the product name, an SDK wording, and the knowledge-base task. His guide can quote these four exactly.